A ticket-resale marketplace tried a speed trick. When a support chat opens, the backend sets up an agent job right away, on the theory that the agent's container will be warm by the time the customer finishes typing. The developer wants to know whether the container really starts at that moment.

In Claude Managed Agents it does not. Creating a session does not by itself start work or provision the sandbox, the container where the agent's tools run. A session created without `initial_events`, the events that seed a session at creation, is only registered. The sandbox comes up when the session first needs it.

The early call still does one useful thing: resources attached to the session, such as files and GitHub repositories, are resolved at creation, so a bad `file_id` or an unreachable repository shows up then. As a way of pre-warming the container, though, the empty create call does nothing.